Projects with `is_coordinated` set to true are the ones that Claude coordinates, and whether an organization's members may work in them depends on the "Project coordinator" setting. To find out when that setting was changed, query `GET /v1/compliance/activities` in the Claude Compliance API and inspect the `updates` of each `ClaudeOrganizationSettingsUpdated` activity. The entry that reports this change has the type `coordinated_projects_enabled`.